A signal, in the context of limiting a Claude task, is a count that the model can see and pace itself to, with nothing enforcing it. Its counterpart is the stop, a limit enforced from outside the model, by the application's code or by the Claude API, which the model can't see. A task budget is an example of a signal, and `max_tokens` is an example of a stop. These are the only two kinds of limit.